**Q: We registered several buckets with the Claude API over time. My understanding is that when I list them, the most recent one shows up first. Can you confirm, and how would I pull up just one?**

That's right. External Storage is the Claude API's name for a registered bucket in the organization's own cloud account, and the List External Storage endpoint in the beta reference returns the organization's External Storage newest first. To read a single one, call Get External Storage with its ID in the path.

```
GET /v1/organizations/external_storage
GET /v1/organizations/external_storage/{external_storage_id}
```

The first request lists the organization's External Storage, and the second gets one External Storage in the organization.